The source type `"scim"` marks an RBAC Group that an identity provider provisioned. In the Claude API, groups of this type cannot be modified. As a result, Update RBAC Group, the beta endpoint at `POST /v1/organizations/rbac_groups/{rbac_group_id}` that Claude Enterprise organizations use to change a group's name, is unable to rename a group whose source type is `"scim"`.